**Make plugin: Claude Code only, right?**

No. The Make plugin's listing in the Claude marketplace names three places you can use it from: Claude Chat, Cowork, and Claude Code. From any of these, the listing says, you can build, run, and manage Make automations and AI Agents, so it covers operating them as well as creating them. The listing also states that the automations and agents are connected to the apps and data they need. The plugin's purpose is to convert recurring work spotted in Claude into these automations and agents, which continue running in the cloud.